**What the ip-legal plugin leaves out**

The ip-legal plugin in Anthropic's claude-for-legal repository covers intellectual property work such as trademark clearance and freedom-to-operate triage, but it intentionally stays out of two zones: drafting patent claims and offering an opinion of counsel. Its cold-start-interview skill lists doing either as a failure mode. If a user asks for one of them, the skill tells Claude to route that user to a patent attorney or prosecutor.